The product manager of a recipe chat app on the Claude API asks for replies that "start within two seconds". Users also notice how long the whole recipe takes to finish, so a quick start followed by a crawl would not please them.

The first decision rule of a measured latency search, the staged comparison of many changes on an eval, turns this request into something testable. It names the wait being optimized and the percentile at which it is read. Any limit on a second wait that the user watches, here the time to a finished recipe, is written in too and held to the same test as the quality bar. Because a target exists, the rule also defines meeting it, for example the point estimate being under two seconds in every pass, meaning every run over the tasks.